# Code review: removed methods in an MCP server's dispatch list

A pull request ports a Model Context Protocol (MCP) server, written in TypeScript, to the design in SEP-2575 ("Make MCP Stateless"). That proposal was created 2025-06-18, is Final, and is kept as a historical record; the current MCP specification governs actual requirements. The pull request still contains these lists:

```ts
const handledFromClient = [
  "initialize",
  "notifications/initialized",
  "logging/setLevel",
  "notifications/roots/list_changed",
  "ping",
];
const sentToClient = ["roots/list", "ping"];
```

**`initialize` and `notifications/initialized`.** Delete both, because the handshake is gone. Negotiate the version on each request through `MCP-Protocol-Version` headers and `_meta` fields, and serve capability discovery through `server/discover`.

**`logging/setLevel`.** This method is removed and no RPC replaces it. Read the level from `io.modelcontextprotocol/logLevel` in the `_meta` of each request.

**`roots/list`.** It no longer exists as a top-level server-to-client RPC. A server that needs the client's roots MUST ask through the `ListRootsRequest` mechanism of MRTR (SEP-2322), the route for server-initiated requests that are scoped to a specific client request.

**`notifications/roots/list_changed`.** Drop the handler. Roots are fetched on demand via MRTR, which leaves a change notification with no purpose.

**`ping`, in both lists.** Remove both entries. The server cannot ping the client because servers can no longer send requests independently. The client has no need to ping the server because any normal RPC call already proves that the server is alive. Connection health belongs to the transport layer: HTTP keep-alives, SSE comments and STDIO process status.